The sector-overview skill, published in Anthropic's anthropics/financial-services repository, closes its Market Overview step with a part titled Key Trends & Drivers. It covers secular tailwinds, meaning long-running forces that favor the sector, and asks for 3-5 major trends. It also covers headwinds and risks, technology disruption vectors, regulatory developments, and merger and acquisition (M&A) activity together with consolidation trends.